**Budgeting for Claude Opus 5.5 here. Cached vs. uncached cost per agent session, any reference point?**

About $1 against about $7 on one measured job. Anthropic took three Claude Opus 5.5 sessions of its 20-issue triage benchmark, run at the model's default effort of `medium` with the 5-minute prompt cache and no pauses between turns. They averaged $1.02 USD each. Re-pricing the same recorded tokens with every input token at the input price and output unchanged gave $6.93 USD. Caching therefore saved 85%, a factor of 6.8. The uncached number is a re-pricing, not a separate run, and Claude Opus 5.5 used thinking in 79% of those requests.